When setup has failed on a Claude Enterprise MCP tunnel install, treat it as a failed setup even if another description also fits, because the first applicable case wins. With the HTTP forward proxy configured, rerun setup. Once it passes, revoke any setup token, check the tunnel's certificate authorities (CAs), complete the failed install or procedure and the remainder of its repair, and confirm proxy use with the tunnel client's `doctor` command. A running stack does the same token, CA and `doctor` steps, but its starting point is Apply the change.